A robotics club wants a read-only status page for the agent that writes its build guides. Members should browse the agent's custom abilities, open one, see its revisions and inspect any revision. Until now the developer has kept that information in a hand-edited wiki table.

Each of those four views matches a `GET` endpoint in the Claude Skills API, which organizes skills and their versions:

```http
GET /v1/skills
GET /v1/skills/{skill_id}
GET /v1/skills/{skill_id}/versions
GET /v1/skills/{skill_id}/versions/{version}
```

In order, they are ListSkills, GetSkill (a skill's details), ListVersions and GetVersion. The paths lengthen as a member drills down from all skills to one version of one skill. Send `anthropic-version`, for example `2026-10-21`, and an API key in `x-api-key` or as `Authorization: Bearer <key>`. The Skills API is no longer in beta, so no beta header is needed.